A two-person team building a bookkeeping assistant for small shops had written their own loop: call the model, run the tool it asked for, feed the result back, repeat. They also kept a server alive for the tools to run on. Most of their week went to that plumbing, and little went to what the assistant should actually do.

Claude Managed Agents fits this team because it is a hosted agent service. Anthropic runs the agent loop, the sandbox and the infrastructure, and the developer only defines the agent. The team would write an agent config, holding the tools, skills, model and system prompt, and an environment config describing the sandbox. Each run of the bookkeeping agent is then a session, and Anthropic provisions a sandboxed container for that session where the agent's tools execute.